Before an AI program advances, a CIO or business leader has ownership decisions to make, and the cross-functional team has its own questions to address, labeled "work out" questions. Both appear at the end of every one of the seven considerations in the guide that Anthropic wrote with Accenture and announced in September 2026, "Deploying AI from pilot to production."